An IT administrator gets a ticket: one employee can't find the option for a sourced report in the **+** menu of the message box, although a teammate has it. The administrator looks for a setting that switches the option on per user and finds none.

The option is **Research** in Claude Desktop on third-party platforms (3P), available in version 20.24353.0 or later, and it has no configuration key of its own. Its behavior follows web search and connectors. If an administrator turns off web search, or the inference provider has no web search and the administrator configures none, Claude searches only the user's connectors. In that situation the menu doesn't offer **Research** to a user who has no connector.

This company had turned web search off. The teammate has a connector and the employee has none, which accounts for the difference.